**Design note: why old secrets and old work return with a backup**

A database backup of self-hosted Claude Managed Agents records the deployment as it stood at one moment, and restoring it brings that moment back. Later security changes are absent from the restored copy. Because the server can act on what it finds as soon as it starts, the cleanup belongs between the database swap and the first server start.

**Vault credentials.** The restored database contains the secrets that were stored when the backup was taken. Any vault credential that you have since replaced or removed is present again in its earlier form. The remedy lies outside the database: revoke the earlier credential at the service that issued it.

**The worker token signing key.** The key that signs workers' tokens also lives in the database. If you replaced it after the backup, the restore reinstates the old one. Deleting its row makes the server create a new key at startup:

```sql
DELETE FROM store_config WHERE key = 'worker_token_key';
```

On Kubernetes, run the statement while connected to `<database>` as `<role>`, the names from your connection string. On Docker Compose, pipe it into `psql` in the `postgres` container from the old Compose directory. A key that hasn't been replaced since the backup needs no action.

**Pending work.** Backups taken on release 0.20.0 or later can also carry scheduled deployments and open workflow runs, which restart the moment a server does. Stop both in the restored database while the server is still down. Backups from earlier releases don't need this step.